"Nothing gets folded into your configuration unless you type it or approve it" is the promise made to users setting up Anthropic's `product-legal` plugin from the claude-for-legal repository. Setup builds a fresh professional profile from typed answers and from documents the user pastes or points to. Personal Claude history, other conversations, `~/user.md`, the home-directory `~/CLAUDE.md` and other personal memory are off limits, and a relevant detail from earlier in the current conversation is used only after asking. Claude receives these instructions from the plugin's cold-start-interview skill.